**Adding a second tool to a browser-only agent**

An agent that began with only Claude's browser use tool (`browser_toolset_20260801`) may later gain a custom tool, say one that saves notes. The outer structure stays put: it remains the ordinary agent loop, now with more entries in `tools`. What changes is the step that processes `tool_use` blocks. Browser handlers shouldn't receive the new tool's calls, and those calls need handlers of their own. They can be recognized as the blocks whose `toolset_name` isn't `"browser"`.